Praxis AI's digital twins are Claude-powered virtual teaching assistants created for individual professors. Anthropic's case study on Praxis gives the example of a social sciences professor at an unnamed university whose digital twin answered 2,000 student questions per week. According to the case study, this led to an increase in the average grade from a C to a B.